**What a project needs so Claude can check itself**

One local command that runs the tests and one local command that runs the build are the basic equipment for letting Claude verify its code. A project with a user interface also has to give Claude sight of what it produced, which means a browser tool or a screenshot utility connected through the open standard MCP. With those pieces available, a team can set up what Claude Academy's AI-native SDLC playbook calls a feedback loop, a practice that lists its prerequisites as none.